One way to judge the quality of a summary is to compare it against reference summaries, and that is the approach of the Recall-Oriented Understudy for Gisting Evaluation score, known as ROUGE. The claude-cookbooks summarization evaluation, which Anthropic built on Promptfoo, includes ROUGE among its three custom evaluations. The implementation is in the file `rouge_eval.py`.